Someone can add a remote MCP server to Claude by entering its URL even when that server has a directory listing. A connection made this way, as a custom connector, never draws on the client secret that the listing's developer gave Anthropic through the developer portal. A second exception covers organizations whose users connect without seeing a consent screen. The OAuth client entered in the portal plays no part in those sign-ins, which run through Enterprise Managed Auth.